**Can I safely model `organization_role` on service account creation events as an enum of just admin and developer?**

Better not. On the `platform_service_account_created` activity in the Claude API compliance feed (`GET /v1/compliance/activities`), `organization_role` is a string holding the organization role the service account had when it was created. It is typically "admin" or "developer", but those aren't the only possibilities: a role that the recording service doesn't recognize is written verbatim. Store it as free text, or give your enum a fallback that keeps the original value. The same record's `service_account_id` (such as "svac_...") tells you which account received the role.